# Architecture decision record: moving a support bot off Claude Sonnet 5

**Context.** The bot runs on Claude Sonnet 5 through the Messages API and resends thinking blocks, Claude's reasoning from earlier turns. We want a newer default model and an escalation model without losing that reasoning in open conversations.

**Decision.** Claude Sonnet 5.5 becomes the default, Claude Haiku 5.5 handles first contact, and Claude Sonnet 5.6 handles escalations.

**Why the reasoning survives**

- Any Claude model reads blocks from Claude Sonnet 5, Claude Opus 4.8, Claude Haiku 4.5, and earlier Opus, Sonnet, and Haiku models, so open conversations migrate intact.
- Sonnet 5.5 reads Haiku 5.5's blocks.
- Sonnet 5.6 reads blocks from Haiku 5.5, Sonnet 5.5, and Sonnet 5.

**Alternatives.** Claude Opus 5.5, Opus 5.6, Fable 5.2, and Mythos 5.2 would also keep reasoning from Haiku 5.5 and Sonnet 5.5. Claude Fable 5.1 and Claude Mythos 5.1 were rejected because they read neither.

**Accepted consequences.** Downward moves drop reasoning for those requests, with no error. Sonnet 5.5 can't read Sonnet 5.6's blocks, and Haiku 5.5 can't read Sonnet 5.5's. A rollback to Sonnet 5 keeps only blocks from its own group of earlier models and none from the three newer ones.

**Required request change.** All three new models have preserved thinking, and such models answer `thinking: {"type": "enabled"}` with a 400 error. Requests will set this instead:

```json
{"thinking": {"type": "adaptive"}}
```

Leaving the field out also yields adaptive thinking on these models. Before any path sets `"disabled"` or `"between_tools"`, we confirm that the target model accepts that type.